**Q: I noticed an `api_keys` array in the Compliance API's effective organization settings response. What's in it, and does it expose the actual keys?**

The secrets are not exposed: key secret values are never included. The `api_keys` field of the `SettingRetrieveResponse` object, returned by `GET /v1/compliance/organizations/{organization_id}/settings` in the Claude Compliance API, is an array of objects listing the Compliance API keys configured for the organization hierarchy.

The entries are ordered by creation time ascending, so the oldest key comes first and the most recently created key comes last. Note that the scope of the list is the organization hierarchy, while the `settings` array in the same response describes the settings in force for one organization.